Many easy cases can dilute a mean, which is a problem when an eval tracks something rare or high-stakes like a safety violation, a data deletion or an irreversible action. In those cases, failing on any single occurrence or reporting the worst case is often closer to what actually matters. A plain average remains the correct default where typical-case quality is being measured. That distinction is drawn by `audit.md`, the checklist in Anthropic's eval-audit-and-sweep skill for the "Picking the Right Model" workshop, under the check named "Aggregation matches the question."